**Claude Code Analytics API: what it reports for Claude Console organizations**

The Claude Code Analytics API gives a Claude Console organization a per-user view of Claude Code, covering each user's activity and an estimated cost. It sits beside the beta Usage and Cost Analytics API, whose cost endpoint, `GET /v1/organizations/analytics/cost`, also produces per-user Claude Code cost with `products[]=claude_code&group_by[]=actor`. The cost figure that the Claude Code Analytics API supplies is an estimate.